**MCP App project structure (TypeScript)**

The typical project structure for an MCP App, an interactive UI built on Model Context Protocol tools and resources, keeps server code apart from UI code. `server.ts` holds the server, which registers the tool and serves the UI resource. The UI lives in `mcp-app.html` and `src/mcp-app.ts`. Three configuration files complete the layout: `package.json`, `tsconfig.json` and `vite.config.ts`.

```
my-mcp-app
├── package.json
├── tsconfig.json
├── vite.config.ts
├── server.ts
├── mcp-app.html
└── src
    └── mcp-app.ts
```